Yuki is a computer science student whose capstone project is a Zoom Team Chat assistant that understands plain requests and schedules meetings. She can't decide whether to begin with the language model or the meeting code.

Neither comes first in the order recommended by the Zoom plugin's LLM-powered Team Chat bot use case, part of the anthropics/knowledge-work-plugins GitHub repository. Its six next steps start with building the basic chatbot. LLM integration is added second, and intent parsing third, which is reading the model's response to see what action the user wants. REST API calls for meetings come fourth. After that she tests the end-to-end flow, and deploying to production is the final step.

The middle steps track the bot's architecture, where a message arrives by webhook, goes to the LLM, is parsed for intent and can then trigger meeting creation.